A dream started with the wrong sessions does not have to run to the end. As long as this research-preview Claude Managed Agents memory curation job is `pending` or `running`, one request moves its status to `canceled` at once, and sending that request twice is harmless because the repeat does nothing. Token totals can lag behind the status: in-flight work winds down over a few seconds, and `usage` might still update, so an exact final figure requires polling until it stops changing. The Python SDK method is `cancel`:

```python
client.beta.dreams.cancel(dream.id)
dream = client.beta.dreams.retrieve(dream.id)  # repeat until usage stabilizes
```